The nCino MCP connector, which links Claude to an nCino environment, exposes two tools named `search` and `execute`. Together they discover and invoke the underlying nCino capabilities. Because capabilities are reached through this pair of tools, new ones become available to the administrator without reinstalling the connector. MCP refers to the Model Context Protocol, on which the connector is built.